**My company's policy blocked a request in Claude Code and I don't know how to carry on. What am I supposed to do?**

You have two ways forward: run `/rewind` and change the message, or run `/clear`. Claude Code 2.1.325 added a line giving exactly this advice under the error that appears when your organization's policy blocks a request. If you are on that version or a later one, look just below the error text and you should see both options listed.